Under `/mnt/memory/`, each agent memory store has a mount-path slug, and that slug is derived from the store's human-readable label. The label is a string between 1 and 255 characters long. The Anthropic Terraform provider's `anthropic_beta_memory_store` data source, which retrieves an existing memory store, exposes it as the read-only `name` attribute.